Reading `anthropic-ratelimit-tokens-remaining` correctly requires knowing which Claude API limit it describes. That header (rounded to the nearest thousand), `anthropic-ratelimit-tokens-limit` and `anthropic-ratelimit-tokens-reset` (an RFC 3339 time) all show values for the most restrictive limit currently in effect. If a workspace's per-minute token limit has been exceeded, for instance, they contain that workspace limit's values. If workspace limits don't apply, they return the total tokens remaining, counting input and output tokens together.